A chief privacy officer at a hotel group has a few AI ideas she would shut down on the spot, and she wants her review tooling to stop them just as fast. The ai-governance-legal plugin in Anthropic's claude-for-legal repository collects these during its cold-start interview with the red lines question: "What's the use case that's an automatic no — the thing someone could propose and you'd stop them immediately without needing to think about it?"

A red line here is a use case that is refused outright. Her answer feeds /use-case-triage, the plugin's skill for reviewing proposed AI use cases. That skill checks each proposal against the red lines before doing anything else and flags anything on the list as an automatic stop.